A support manager knows exactly how incoming tickets should be sorted and routed, but she assumes that automating it is a job for engineers.

Dust, a platform for building AI agents, starts from the opposite premise: the most useful agents are built by the people closest to the work. It calls them "AI operators," and its examples include a RevOps lead automating deal prep, a chief of staff rebuilding onboarding, and a support manager turning ticket routing into a system. "They're not always engineers," said co-founder and CTO Stanislas Polu in Anthropic's Dust case study. The premise holds only if those agents act reliably across a company's systems. Polu said Dust's goal was agents accurate and capable enough that enterprise teams trust them with real work, because "You can't save time with AI you don't trust."